**Omitted versus empty `availableDisplayModes`**

`availableDisplayModes`, passed in the second argument of the MCP Apps SDK `App` constructor, behaves differently when it is absent and when it is empty. With no list at all, Claude treats the view (a rendered instance of the MCP App's UI) as supporting both `inline` and `fullscreen`. With an empty list, or a list without `fullscreen`, Claude shows no expand button above the view and doesn't automatically move it out of the conversation. This second argument lacks `fullscreen`:

```ts
{ availableDisplayModes: ["inline"] }
```